A newly promoted head of engineering at a publishing company has been told to rebuild the way her department makes software around AI. She has eight teams, a long list of ideas, and no clear first move.

Anthropic addressed that starting point in its December 17, 2026 article "The path to an AI-native SDLC: where and how to start." SDLC stands for software development life cycle, the stages through which software gets built. The article covered the prerequisites and gave three steps for getting started:

1. Agree on targets.
2. Find your biggest bottleneck.
3. Fix it with one team.

Applied to her department, the steps mean settling on targets first, then identifying the point where work is held up most, and then choosing one of her eight teams to fix it. The article's first fix is scoped to a single team and a single bottleneck.